**Reference card: where the interleaved thinking beta header goes**

Interleaved thinking lets Claude reason about a tool result before it makes the next tool call. On the Claude API, requests with adaptive thinking (`thinking: {"type": "adaptive"}`) get it without extra setup. This card is for requests with manual extended thinking, which must send the beta header `interleaved-thinking-2025-05-14`. Both examples target Claude Sonnet 4.6, where the header works but is deprecated.

| Client | Call | Header |
| --- | --- | --- |
| Python SDK | `client.beta.messages.create` | `betas=["interleaved-thinking-2025-05-14"]` |
| `ant` CLI | `ant beta:messages create` | `--beta interleaved-thinking-2025-05-14` |

**Python SDK.** The body is passed as keyword arguments. Here `calculator_tool` is a tool definition with `name`, `description` and `input_schema`. Blocks are selected by `type` and not by position.

```python
response = client.beta.messages.create(
    model="claude-sonnet-4-6",
    max_tokens=16000,
    thinking={"type": "enabled", "budget_tokens": 10000},
    tools=[calculator_tool],
    messages=[{"role": "user", "content": "What do 80 tickets cost at $35 each?"}],
    betas=["interleaved-thinking-2025-05-14"],
)

for block in response.content:
    match block.type:
        case "thinking":
            print(block.thinking)
        case "tool_use":
            print(block.name, block.input)
        case "text":
            print(block.text)
```

**`ant` CLI.** The body arrives as YAML through a heredoc, with the same five fields.

```bash
ant beta:messages create --beta interleaved-thinking-2025-05-14 <<'YAML'
model: claude-sonnet-4-6
max_tokens: 16000
thinking:
  type: enabled
  budget_tokens: 10000
tools:
  - name: calculator
    description: Perform arithmetic calculations.
    input_schema:
      type: object
      properties:
        expression:
          type: string
          description: The math expression to evaluate.
      required:
        - expression
messages:
  - role: user
    content: "What do 80 tickets cost at $35 each?"
YAML
```

The header serves manual extended thinking on Claude Sonnet 4.6, Claude Opus 4.5, Claude Sonnet 4.5 and Claude Haiku 4.5. Claude 4.7 and later models do not support `type: enabled` and return a 400 error for it.